**What do the data science people at AES think generative AI is good for in energy?**

Dr. Sean Otto, Senior Director of Data Science and Analytics at AES, located its value in how work gets done: "The power of GenAI is in process improvement." In Anthropic's case study on AES's use of Claude for safety audits, he envisioned AI bringing positive change to a traditionally conservative industry. "AI is important because it's driving innovation and pushing people to question traditional ways of doing things," he said. "We're reimagining processes that have been unchanged for decades." AES as a company sees generative AI as a transformative force in the energy industry.